**Fable and Mythos in a refusal retry**

*A developer who thinks only the newest versions qualify:* We're still on `claude-fable-5` and `claude-mythos-5-1`. Do we have to upgrade before we can detect a refusal in code and resend it to another model?

*Answer:* No upgrade is required, since both IDs are supported for retrying a refused request on another model. The supported Claude Fable models are `claude-fable-5-2`, `claude-fable-5-1` and `claude-fable-5`. The supported Claude Mythos models are `claude-mythos-5-2`, `claude-mythos-5-1` and `claude-mythos-5`. The retry starts when a response has `stop_reason: "refusal"`. Whichever model takes the second attempt validates the request normally, so make sure its settings suit that model.